Meeting Note-Taker and Language Learning Tutor are two project ideas in the ElevenLabs <> Claude cookbook (anthropics/claude-cookbooks), proposed as things to build after its voice assistant. The Meeting Note-Taker would record and transcribe meetings in real time, then use Claude to generate summaries, action items and key takeaways from the conversation. The Language Learning Tutor would offer conversation practice in any language with real-time feedback; in the cookbook's description, Claude can correct pronunciation, suggest better phrasing and adapt difficulty to the learner's skill level.